**The second file that a failed script leaves behind**

A furniture maker's warranty-claims agent runs on Docker Compose with customized server settings. During an upgrade, the preparation script failed on its first run. The developer reruns it, copies `.env` across, and assumes that nothing else is missing because no error appears.

Self-hosted Claude Managed Agents keeps those settings in `compose.config.yaml`. Without that file, the server starts with default settings and gives no warning.

Whenever `keep-names.sh`, the script that records database and volume names in `.env`, failed or didn't run the first time, copy the settings file too. From the old Compose directory, with the old containers running:

```bash
sh "<new-directory>/keep-names.sh" && cp .env "<new-directory>/"
cp compose.config.yaml "<new-directory>/"
```

Here `<new-directory>` is the full path of the new Compose directory. Afterward, redo any edits for the new release in both overwritten files.